**Answering several Claude tool requests at once**

Suppose Claude asks for the weather and the time in the same turn, through two `tool_use` blocks naming `get_weather` and `get_time`. A client of the Claude Messages API runs both and replies with a single user message, not one message per tool. Its `content` list holds two answers, one per request, and each answer is a `tool_result` block. In Python, with `weather_call` and `time_call` as the two `tool_use` blocks:

```python
{
    "role": "user",
    "content": [
        {"type": "tool_result", "tool_use_id": weather_call.id,
         "content": "The weather in San Francisco, CA is 72 degrees and sunny."},
        {"type": "tool_result", "tool_use_id": time_call.id,
         "content": "The time in San Francisco, CA is 12:32 PM."},
    ],
}
```